The path to `report.html`, together with a one-line headline, is the preferred way for `/claude-api build-eval` to report results in the chat. This `claude-api` skill command, which builds and runs an eval of a Claude app, avoids listing individual cases, prompts or per-case scores in the conversation. Claude calls out one or two specific cases only when the user has a reason to look at those first.